**How to Start Using Atlassian MCP in Claude Code**

This guide covers Atlassian MCP, the Claude marketplace plugin that links Claude Code with Atlassian Cloud products such as Jira, Confluence and Compass.

**Step 1: Connect an Atlassian Cloud account.** The account connection comes before any prompting. The integration authenticates with OAuth 2.1, and the permissions that you already hold in Jira and Confluence are respected.

**Step 2: Decide what you want done.** Everything is requested through natural language commands. The plugin's listing says that you can generate status reports, manage sprints, create and manage issues, access documentation, search your organization's knowledge base and automate common workflows.

**Step 3: Write the request as a plain prompt.** The listing suggests four prompts to try:

- "Create Jira tasks from these meeting notes"
- "Generate a weekly status report for the Engineering project and publish to Confluence"
- "Search our Confluence for documentation about the authentication system"
- "Convert this spec document into a backlog with an Epic and child tickets"

**Step 4: Use it for workflows that turn documents into tickets.** The first and last of those prompts match the two automated workflows that the listing gives as examples. In one, meeting notes are converted into Jira tickets. In the other, a specification document becomes an organized backlog with proper Epic hierarchies, where an Epic is the item that has child tickets beneath it.